With a signing call an hour away, a deputy general counsel needs to find the verdict on a software vendor's IP terms without hunting through pages of commentary. The memo from the ip-clause-review skill, part of the ip-legal plugin in Anthropic's anthropics/claude-for-legal repository, follows a fixed order:

1. work-product header
2. bottom line
3. assignment gap check
4. clauses by severity
5. consistency flags
6. jurisdiction note
7. approval routing

He can therefore read the bottom line directly under the header and find approval routing at the end. The skill states its goal as "a memo the lawyer can act on in one pass." To that end the memo is to tell him what each IP clause does, how it deviates from market or from his team's standard position, what the risk is and, where appropriate, the specific redline to propose.